Sessions that keep running are not proof that their memory is being saved in Claude Managed Agents. An existing session can continue while none of its writes reach the memory store, and at the same time new sessions are unable to reference that store. This is the state of a store after archiving, which blocks writes and is permanent. Calling `.archive()` on a production memory store is reserved for cases where the user has explicitly asked.